A nonprofit's part-time IT coordinator, Graham, keeps adding new staff to Claude by hand. The organization is on a Claude Team plan and signs in through PingOne, and he has heard that Ping can push accounts into apps on its own.

That push mechanism is SCIM provisioning, and with Ping Identity it is available for Claude only on Enterprise plans and eligible Console organizations. The limit holds for both PingOne and PingFederate. On a Team plan, Graham skips the SCIM step of the PingOne setup entirely and continues with assigning the user population. The option open to him is JIT (just-in-time) provisioning, which Team plans can use instead of SCIM.